On the laptops that a desktop support technician looks after, protective software inspects every newly arrived program before it can run. Developers had complained that updating their coding tool sometimes failed after a few seconds, and that its background service would not come up.

Claude Code 2.1.162 improved two steps with this situation in mind: background service startup and the verification performed by `claude update`. Both now wait out endpoint-security scanning of new binaries instead of failing after 5 seconds. A binary here is the new Claude Code program file that the security software is scanning. With version 2.1.162, a scan that takes longer than 5 seconds is waited out, both when a developer runs `claude update` and when the background service starts.